The when-to-start line for dynamic workflows in Claude Managed Agents (beta) is a sentence in the agent's `system` prompt that says which tasks warrant a workflow run. It has to carry a condition. An illustrative wording is "Start a workflow run only when the task involves hundreds of documents." A line that orders a run for every request is the version to avoid, because every agent in a run uses tokens and runs belong only on the tasks that need them.